A firm's office manager is working out which administrative jobs the lawyers' new tool takes over. She has two questions: does it check new clients against existing ones, and does it dispose of old files? For the matter-workspace skill in Anthropic's claude-for-legal product-legal plugin, which keeps each engagement in its own matter folder, the answer to both is no.

The skill does not run a conflicts check. It treats conflicts as the practitioner's or firm's job, and the intake interview for a new matter only captures what the user declares. It also does not enforce retention. Running `/product-legal:matter-workspace close <slug>` archives a matter by moving it to `matters/_archived/<slug>/` and does not delete it, and retention policy is out of scope. Closed matters remain readable for retention and conflicts purposes, and both jobs stay with the firm.